Tomás, a backend developer, is helping set up Notion access for Claude in his team's channels. He has started looking for an MCP (Model Context Protocol) server to point it at. A colleague says not to bother, because she already linked Notion to her own claude.ai account.

Both are thinking of something else. The Notion connector in Claude Tag calls Notion's HTTP API. It is not an MCP server, and it is not a member's personal claude.ai connector such as the colleague's. Tomás needs an internal integration created in Notion, whose secret an admin enters at **Organization settings > Claude Tag > Claude's connectors**, where the allowed website is preset to `api.notion.com`. He should also pair the connector with the Notion plugin from Anthropic's plugin marketplace, which tells Claude how to call that API.